**When does a running Claude Desktop app notice a bootstrap config change?**

*I expected the very next background check to pick up our edit. I also tried bumping `expiresAt` to force things along, and nothing happened. What am I misunderstanding?*

Two things. First, one sighting of a new response isn't enough: a running Claude Desktop app acts on a changed bootstrap response only after two consecutive background re-checks come back with the same values. A re-check is the app's periodic background fetch from your bootstrap server, and `configRecheckIntervalMinutes` defaults to 10 minutes.

Second, `expiresAt` doesn't count as a change. If it is the only difference between two responses, the app regards the configuration as unchanged, so editing it alone triggers nothing.